Aiko builds game tools. Her design discussions with Claude Code run long, full of abandoned ideas and file exploration. Once a proposal is settled, she copies it out, starts a fresh session and pastes it in, so the implementation begins without all that back-and-forth.

A Claude Code setting removes the copy-and-paste routine: `showClearContextOnPlanAccept`. It affects the prompt that plan mode (the permission mode where Claude researches and proposes before working) shows when a plan is ready. With the setting enabled, a new option appears first in the list. Choosing it approves the plan and clears the planning context in one step.

The extra entry only shows up when the setting is on. The usual choices remain alongside it, including **Yes, manually approve edits** and **No, keep planning**, so Aiko can still approve without clearing anything when she wants the earlier discussion kept.